**Q: My service is all async code. Does the Python SDK for Claude have something for that, or only a blocking client?**

It has both. The Anthropic Python SDK for the Claude API ships two client classes in the same `anthropic` package: `anthropic.Anthropic()` is the synchronous client, and `anthropic.AsyncAnthropic()` is the async one.

```python
import anthropic

client = anthropic.Anthropic()             # synchronous
async_client = anthropic.AsyncAnthropic()  # async
```

For your service, create `AsyncAnthropic`. A plain `pip install anthropic` is enough to get it, running on the default httpx2 HTTP backend. An optional aiohttp backend is also available for high-concurrency async workloads.